Anthropic's icd10-cm-skill, a diagnosis-coding skill in the Claude for Healthcare plugin, splits the coding of a clinical note into two distinct steps. The first is deciding which conditions belong on the claim. The second is finding the exact ICD-10-CM code for each of them. The skill warns that both steps cause errors: coders miss claims by listing the wrong conditions, and also by coding the right condition at the wrong specificity.